`Let members know they can now tag Claude` is a toggle on the Launch step of setup for Claude Tag (Claude working in Slack, on Team and Enterprise plans). It has Claude Tag send each member a direct message saying it's available, and those messages do not count toward billing. The toggle is on by default. Turn it off until your pilot channel is running well and you want wider adoption. The choice is not offered if you paired a whole Slack Enterprise Grid.